Team leads at a mapping startup approve requests for more Claude Enterprise budget in a chat thread, and someone then adjusts each person's cap manually. A developer proposes a small approval screen to replace the thread.

The Spend Limits API supplies both halves of that screen, through two scopes on an Enterprise Admin API key. To fill the screen, `read:spend_limits` reads the spend limit that applies to each member and the increase requests that members have submitted. To act on it, `write:spend_limits` approves or denies those requests and sets or clears a per-user spend limit.

The write scope does not include the read endpoints, so a screen that shows a request and then approves it needs both scopes on its key. Only the primary owner can select them, as they fall outside the Compliance API.